A developer at a courier firm, Tomasz, is building an AI agent that contacts recipients by phone message. He has two worries: he doesn't want a different action for each kind of message, and he wants the agent to find out whether a message arrived.

Infobip Message, a plugin listed in the Claude Marketplace, addresses both points. According to its listing, it lets an AI agent send messages across SMS, RCS, MMS, and Viber through a single tool call, meaning one request from the agent to a tool that the plugin supplies. The listing also describes the possibility of getting delivery reports back, "so your agent knows whether the message landed." For Tomasz, the single call answers the first worry, and the delivery report, when one comes back, answers the second.